# Marketplace-level installation defaults in the Claude Plugins API

A plugin marketplace holds a set of Plugins, and each Plugin can have an organization-wide installation setting. An administrator who does not want to configure Plugins one at a time can give a whole marketplace a default. The Plugins API does this through the Update Plugin Marketplace endpoint, `POST /v1/organizations/plugin_marketplaces/{marketplace_id}`.

The request body has one parameter, `default_installation_preference`, of type `PluginInstallationPreference`. Four values are valid: `required`, `auto_install`, `available` and `not_available`. After a marketplace has been given a default, later calls can switch it to another of those values, but the default cannot be removed.

The default works as a fallback. Any Plugin in the marketplace that lacks a setting of its own takes the default as its organization-wide setting, and this extends to Plugins that join the marketplace afterward. Suppose a marketplace named `engineering-tools` contains ten Plugins, two of which already have individual settings. Setting the default to `available` gives that value to the other eight, and an eleventh Plugin added next month without its own setting gets `available` as well.

Ownership limits which marketplaces qualify. The endpoint works on marketplaces that belong to the organization itself. A personal marketplace belonging to a member is out of reach, and a request that targets one returns HTTP 403.

Eligibility also depends on the type of organization. Only Claude Enterprise organizations can use the Plugins API, this endpoint included. Claude Platform (Claude Console) organizations have no access to it, and neither do organizations that have HIPAA readiness enabled.